The prompt of the `/fact-check` command in the research agent of Anthropic's claude-agent-sdk-demos repository ends with a two-sentence instruction to Claude: "Be rigorous and objective. Acknowledge uncertainty where it exists." This is the last line of the file `fact-check.md`, placed after the five-step verification process and the FACT CHECK REPORT output template.